**Q: What do I actually get at the end if Claude uses the process-optimization skill from Anthropic's Operations plugin?**

The skill tells Claude to produce a before/after process comparison, which sets the process as it runs now against the redesigned version. Three things accompany that comparison: specific improvement recommendations, estimated impact and an implementation plan. The impact is an estimate, and the skill's framework names four measures of impact: time saved per cycle, error rate reduction, cost savings and employee satisfaction improvement. The exact instruction reads: "Produce a before/after process comparison with specific improvement recommendations, estimated impact, and an implementation plan."